A clinical fellow evaluating new software asks what happens if a tired student dictates the wrong date or the wrong name while recording a client call. She does not want mistakes landing in the file unseen.

The `/client-comms-log` skill in Claude for Law School Clinics, Anthropic's legal-clinic plugin, places a check before the write. In `--add` mode, which logs a new entry, the skill tells Claude to show the user the formatted entry and ask for confirmation before anything goes into the case's log. Its reasoning is stated plainly: "Clinic records should be reviewed before they're written, not after." The timing matters because the log is append-only. Past entries are not edited, and a wrong one has to be corrected by a new entry that references it, so the confirmation step is the student's chance to fix the date first.